# Avoiding an empty tool result when an MCP server sends only structured data

An MCP (Model Context Protocol) tool can return structured data with no accompanying text block. Carrying the same data as serialized JSON in text is a SHOULD rather than a requirement, so a client that forwards only text could end up giving Claude nothing. The Rust client from the "Build an MCP client" tutorial (2026-07-28 docs version) covers this case. Here `payload` holds the joined text blocks:

```rust
if payload.is_empty() {
    if let Some(structured) = &tool_result.structured_content {
        payload = structured.to_string();
    }
}
```

With no text available, Claude gets the serialized `structured_content` in its place.